Custom roles reach the members of a Claude Enterprise organization by way of an intermediate object. An administrator tracing that object should look one level up, to the parent organization that holds a company's linked Claude organizations and where single sign-on is set up, because that is where it belongs. The object that ties members to custom roles is the group.